**Q: Our tenant already supplies a plugin in Claude for Government, but my organization wants its own version. If I add one with an identical name, which do my members get? I figured the tenant's always wins.**

Yours wins for your members. When an organization owner in Claude for Government adds a plugin with the same name as one inherited from the tenant, the organization's plugin takes priority over the inherited one for that organization's members. Connectors follow the same rule. The tenant's item, labeled **Inherited from your tenant** on the organization-level Config page, still cannot be changed from that page. The priority depends on the name, so match the inherited item's name.